To read spend for Claude Models on Google Cloud (Anthropic managed), you can't use the Admin API's legacy cost report, since that platform offers only the legacy usage report, `GET /v1/organizations/usage_report/messages`. Dollar figures come from the `/cost` endpoint of the Usage and Cost Analytics API (beta), called through the organization-level base URL by a caller holding `costAnalytics.list`. Token and request counts from `/usage` use that base URL too, and the permission they require is `usageAnalytics.list`.